**How the custom retention window counts time**

A custom retention window in Claude Enterprise deletes conversation content automatically, and its clock starts at a different point depending on the item. For a chat, the clock runs from the last message. For a project, it runs from the last update. When a chat is kept inside a project, the project's window applies instead of the chat's.